To send spans from every workspace but a few to an observability platform, choose **All except** on the Claude OpenTelemetry destination; **All** and **Selected** are the alternatives. These values belong to the **Workspaces** setting. Separately, you decide between **Metadata only** and **Full content** for the spans that the Claude API sends. That choice is the **Span content** setting, located in the **Traces** section of the destination form in the Claude Console.